Ingrid, a systems administrator, likes to type each command herself and see what it does. She has the anthropics/claude-quickstarts repository, has run `npm install` in `managed-agents/assistant-ui`, and wants the spreadsheet analyst running in her browser.

Manual setup of the assistant-ui Managed Agents quickstart takes three commands:

```bash
ant auth login
ant apply agents environments
npm run dev
```

The first signs her in with the `ant` command-line tool; alternatively she can export `ANTHROPIC_API_KEY` and put it in `.env` for the app. The second is a one-time step that creates one agent and one environment, the agent's sandbox, and records their IDs in `claude-lock.json`. The third starts the app at http://localhost:3000, where she can drop in `sample_data/sales.csv`.